**How to Send Commands with the Zoom Video SDK for Linux**

The command channel is the Zoom Video SDK feature used to send and receive commands. The `video-sdk/linux` skill in the partner-built Zoom plugin for Claude (repository `anthropics/knowledge-work-plugins`) sets out conditions that a Linux application must meet when using it. The steps below follow that skill's guidance.

**Step 1: Put both parties in one session.** The skill describes the command channel as session-scoped. It does not span different sessions, so the sender and the receiver must both be in the same session. A bot joined to one session cannot use the channel to reach a participant in a different session.

**Step 2: Run a GLib main loop.** Use `g_main_loop_run()` to keep the program alive. The skill warns that while/sleep loops don't dispatch SDK events, and it lists the GLib main loop as a requirement of the Linux SDK.

**Step 3: Keep SDK calls on the main thread.** Suppose a background thread finishes some processing and wants to send a command. Calling the SDK directly from that thread returns error 2 (Internal_Error), according to the skill. The background thread should instead use `g_idle_add()`, which schedules the call on the GLib main thread.

**Checking a failure.** If a call comes back with error 2, look at which thread made it. If SDK events never fire, check whether the program is sitting in a while/sleep loop. If commands do not reach the other party, confirm that both ends share a session.